**What is the "00-warmup" breakout in Anthropic's agent-sdk-workshop? Is it a new agent I have to learn?**

No, you have already met this agent. The `00-warmup` breakout, titled "Warmup — The Bridge", takes the company-briefing agent from the workshop's guided demo and rebuilds it. The task is unchanged and it covers the same companies. What changes is the interface. In the guided demo you configured the agent by flipping three booleans. The warmup has you assemble it the way the workshop's breakouts do: you choose tool categories, choose sub-agents, and write the system prompt yourself. You start it like this:

```bash
./workshop breakout 00-warmup
```

Because the briefing task is familiar, the only new thing to absorb is how breakout configuration works.